**Troubleshooting: errors when approving or denying a spend limit increase request**

These entries apply to the Claude Enterprise Admin API (public beta). A spend limit increase request is a member's ask for a higher cap on usage credit spending, and admins resolve it with a POST to `/v1/organizations/spend_limit_increase_requests/{spend_limit_increase_request_id}/approve` or the matching `/deny` path.

**400, "this endpoint is not supported for this organization type".** The organization is not on an Enterprise plan. Approve and deny both return this error.

**400, "overage billing is not enabled for this organization".** Usage credits are not enabled. This error also comes from either endpoint. The Primary Owner can turn usage credits on under Billing settings in Claude.

**404.** Two causes produce this status on approve and deny alike. Either no request with that `slir_` ID is found in the organization, or the person who submitted it is no longer a member.

**400 on approve, caused by `amount`.** The value was negative, fractional, or not a valid decimal string. Send a non-negative integer in minor units as a string, such as `"75000"`.

**400 on approve, "period: not yet supported".** The body set `period` to something other than `"monthly"`. Send `"monthly"` or omit the field, since that value is the default.

**400 on approve, "spend limit increase request is already resolved".** The request is no longer pending, because it was approved or denied earlier. Running the same approve call twice produces this error on the second attempt, even though the first attempt worked.